A product designer is sketching a shared drawing feature for a Zoom Video SDK app on Linux. Before committing, he asks the engineers how fast and how large the updates between participants can be, and whether every update is sure to arrive.

The Zoom plugin's Linux guide, in Anthropic's knowledge-work-plugins repository, lists the limits of the command channel, which passes custom data between participants. The maximum message rate is 60 messages per second. The recommended maximum message size is about 1KB. Reliability is best effort, meaning delivery is not guaranteed. Scope is the same session only.

For his feature, this means sending no more than 60 updates each second, keeping each near or under 1KB, and designing with the expectation that some updates may not arrive.